During a long job, the progress view of a video-encoding service's build agent simply ends. No final reply appears, although the agent is still busy.

A quiet stream can explain this. A self-hosted Claude Managed Agents server can close a session's event stream once 10 minutes go by without an event, and it can do so while the agent is working. A basic loop in the Python SDK's beta API has no reconnection of its own:

```python
with client.beta.sessions.events.stream(session_id) as stream:
    for event in stream:
        print(event.type)
```

A closed stream therefore doesn't prove that the turn finished. The developer can check the session's status with `ant beta:sessions connect <session_id>` or in the server's console, and should add reconnection to the service. That logic must allow for a gap, because a newly opened stream delivers only the events that follow its opening.